# Timeline of a Review Run With the Claude Code Base Action

The README for `anthropics/claude-code-base-action`, which runs Claude Code in GitHub Actions, contains a pull request review workflow. This is the order of events up to the point where a later step can read the result.

**The trigger.** A `pull_request` event arrives with type `opened` or `synchronize`, the two types that the workflow lists:

```yaml
on:
  pull_request:
    types: [opened, synchronize]
```

**The checkout.** A job starts on `ubuntu-latest`. Its first step uses `actions/checkout@v6` and sets `fetch-depth: 0`.

**The review.** A step with `id: code-review` runs `anthropics/claude-code-base-action@beta`. The prompt directs Claude to look at code quality, potential bugs and performance issues, to suggest improvements where appropriate, and to write the review as markdown text.

**The log.** The run leaves an execution log, a JSON file whose path the action reports in its `execution_file` output. Each top-level event that the SDK writes there has a `type`. Text from the assistant is nested under `message.content`, where it appears in blocks of type `text`.

**The handoff.** Later steps reach the action's outputs through the step's `id`. The review example loads the log like this:

```js
const fs = require('fs');
const executionFile = '${{ steps.code-review.outputs.execution_file }}';
const executionLog = JSON.parse(fs.readFileSync(executionFile, 'utf8'));
```

A workflow that needs typed automation output is advised to take a different path at this stage. The README recommends adding `--json-schema` to the `claude_args` input, which passes arguments to the Claude CLI, and then reading `steps.<id>.outputs.structured_output` instead of parsing the full log.

The base action enforces no trust boundaries itself. Where a workflow processes untrusted input, including fork pull requests, the README points to `anthropics/claude-code-action` as the supported path.